Wind-farm telemetry flows through a Rust service, and its developer wants Claude to query turbine readings with a tool. After seeing a colleague's TypeScript agent run tool calls automatically, the developer searches the Rust SDK for the same helper and finds nothing.

That helper is the tool runner, a beta feature that runs tools when Claude calls them, handles the request and response cycle, and manages conversation state. It's available in the Python, TypeScript, C#, Go, Java, PHP and Ruby SDKs. The Rust SDK doesn't have one.

Rust code uses the manual tool-use loop instead. The telemetry service handles the tool calls, the tool results and the conversation management itself. The manual loop is also the recommended route in any language when you need human-in-the-loop approval, custom logging or conditional execution.